A release engineer, Aisha, sets up a separate non-human identity for each automation her team runs. With a dozen of them in place, she wants her Rust provisioning tool to make new ones, check existing ones and change them from code.

The Anthropic Rust SDK exposes service accounts in beta at `client.beta().organization().service_accounts()`. Creating one is `create(ServiceAccountCreateParams)`, a `POST /v1/organizations/service_accounts`. Reading and changing share the path `/v1/organizations/service_accounts/{service_account_id}`: `retrieve(ServiceAccountRetrieveParams)` uses GET, while `update(ServiceAccountUpdateParams)` uses POST. All three return a `BetaServiceAccount`. For an inventory, `list(ServiceAccountListParams)` calls `GET /v1/organizations/service_accounts` and returns `Page<BetaServiceAccount>`.

```rust
// params: ServiceAccountUpdateParams
// POST /v1/organizations/service_accounts/{service_account_id}
client.beta().organization().service_accounts().update(params).await
```

Aisha's tool lists the accounts first, then creates or updates as its configuration requires.